First choices about spend governance in Claude Enterprise are not locked in. As data arrives, an organization can revise them, and every revision takes effect from that moment forward. This holds for three settings: the default model, the effort caps that limit the effort level available to a role, and the cadence on which spend is reviewed.